Lucía freelances as an iPhone developer, and an estate agent wants Zoom sign-in for virtual viewings. She needs to make a random secret on the device, hash it, and keep it safe.

The iOS Swift example in the Zoom plugin's PKCE guide (Anthropic's knowledge-work-plugins repository) does all three. PKCE, or Proof Key for Code Exchange, calls the secret the verifier and its hash the challenge. The verifier comes from 32 random bytes:

```swift
var buffer = [UInt8](repeating: 0, count: 32)
_ = SecRandomCopyBytes(kSecRandomDefault, buffer.count, &buffer)
```

Once those bytes are encoded as a URL-safe base64 string, CryptoKit (`import CryptoKit`) hashes the verifier's UTF-8 data for the challenge:

```swift
let data = verifier.data(using: .utf8)!
let hash = SHA256.hash(data: data)
```

The verifier is stored in the Keychain, ready for the token exchange:

```swift
KeychainWrapper.standard.set(verifier, forKey: "pkce_verifier")
```